JetBrains does not try to create the safest model itself, CTO Vladislav Tankov said in an August 2026 interview with Anthropic about Claude Fable 5. The company expects the red teaming and everything else done on Anthropic's side to be enough to believe the model is safe. Its own work is a systematic approach to deployment, which Tankov described as creating the infrastructure and the safety net around the model and the harness rather than tweaking the model itself.